**`marketplace.json` for design system plugins**

`.claude-plugin/marketplace.json` describes a plugin marketplace that delivers design systems (brand files for designs and slides) to users of Claude Desktop on third-party (3P).

```json
{
  "name": "acme-brands",
  "owner": { "name": "Acme" },
  "plugins": [
    {
      "name": "acme-design-system",
      "source": "./acme-design-system"
    }
  ]
}
```

`name` is the marketplace's name and `plugins[].name` is the plugin's, both without spaces. `owner.name` holds the company or team. `plugins[].source` points to the plugin's folder, which must be in the same repository and can't be a Git submodule.